Tomasz maintains an open-source charting library and has forty candidate notes that he might write down for Claude Code. He can't tell which ones are worth keeping. A two-question test sorts them:

1. Could Claude find this by reading the code?
2. Would Claude actually go and look?

When both answers are yes, the note is left out.

His note about which test framework the project uses fails the test, since Claude reads the code at the start of every task and finds the test framework there. His note about a release decision that the maintainers made on a call survives, because it appears nowhere in the repo and the first answer is no. A detail that is in the code but that Claude wouldn't think to look for gets a no on the second question, so the test doesn't rule it out.